**Onboarding brief for a new operator of the MCP tunnel stack (Claude Enterprise)**

You are taking over the containers that let claude.ai members reach private Model Context Protocol (MCP) servers. One deployment of this stack, in a cluster or on a host, is called an install, and a typical install runs three parts.

| Part | Job |
|---|---|
| `tunnel-client` | Opens outbound connections to Anthropic, using a connect token |
| `mcp-proxy` | Matches the hostname of each request to a route, the named pointer to an MCP server's internal URL |
| `setup` | Creates the proxy's server certificate and its certificate authority (CA), and adds the CA to the tunnel with a setup token |

**What happens on a request.** The connection starts on your side: `tunnel-client` connects out to Anthropic and stays connected. A request from Claude arrives encrypted at the tunnel client and moves on to `mcp-proxy`. Decryption happens at the proxy, which then finds the route and hands the request to the MCP server. The server's response goes back the way the request came.

**What to do about your predecessor's tokens.** If the previous operator has left the organization, the tokens that they created or deployed remain valid. Handle the two kinds differently:

1. Replace any connect token that passed through their hands.
2. Ask an Owner (a member with the Owner or Primary Owner role) to revoke the setup token.
3. After the revocation, check the tunnel's CAs.